Form parts labelled `files` are not read when a Claude Enterprise organization uploads a new version of a Plugin; the brackets are part of the required name. Each file part has to be called `files[]`, as in `-F 'files[]=@/path/to/file'` with cURL, and `release_notes` may be added optionally. Anyone who has created a Plugin through the Claude Plugins API already knows this `multipart/form-data` layout, because Create Plugin Version (`POST /v1/organizations/plugins/{plugin_id}/versions`) reuses it. The API is unavailable to Claude Platform (Claude Console) organizations and where HIPAA readiness is enabled.